**Q: My code reads `resolved_by.email_address` for every decided connector request, on the assumption that a person always makes the call. Safe?**

No, handle three cases. In an entry from List Connector Request Requesters, part of the beta Connectors API for Claude Enterprise organizations, `resolved_by` says who decided the request, and it can be:

- A member of the organization (`BetaConnectorUserActor`), given by identity only: user ID, name and email address.
- The Admin API key that acted (`BetaConnectorAPIActor`), identified by its ID.
- Null, in the same cases where `resolved_by` is null on a Connector Request.

Your email lookup fits only the first case, so check for null and for the kind of actor before reading it. Don't confuse the field with `actor`, which is the member who asked for the connector.